The health feature of Claude for iOS reads data from Apple Health in six areas: activity, workouts, vital signs, body measurements, sleep and nutrition. Claude accesses this data only when two conditions are met: the user has asked a question that requires it, and the user has granted permission. Permission is mandatory, and Claude requests specific health data categories as they are needed. The feature is in beta, requires a Pro, Max, or Ultra plan, and is limited to the US. Claude is not a medical device and cannot provide medical guidance, so a licensed professional should always be consulted.